One C# codebase powers a real estate listing writer that is deployed twice, once on AWS and once on Google Cloud. The developer copied the AWS setup to the Google deployment and then couldn't find where to say which workspace the requests belong to.

In the Anthropic C# SDK, two beta platform clients take a workspace ID, and each accepts it in a different place.

- `AnthropicAwsClient`, from `Anthropic.Aws`, is for Claude Platform on AWS. Set `WorkspaceId` directly on the client, or set the `ANTHROPIC_AWS_WORKSPACE_ID` environment variable.
- `AnthropicGoogleCloudClient`, from `Anthropic.GoogleCloud`, is for Claude Models on Google Cloud (Anthropic managed). Set `WorkspaceId` on an optional `GoogleCloudClientOptions` value, or set the `ANTHROPIC_GOOGLE_CLOUD_WORKSPACE_ID` environment variable.

The property name is the same in both cases, but its location differs. A team that prefers environment variables gives each deployment the variable named for its own platform.